**Q: Are subagent definitions fixed at startup? Some of my requests need a tougher reviewer than others.**

They can change with each request. In the Claude Agent SDK, write a factory function that returns an `AgentDefinition` (the object that describes a subagent) and call it inside the `agents` option of `query()`. The agent is created at query time, so every request can use different settings. In Python:

```python
def create_security_agent(security_level: str) -> AgentDefinition:
    is_strict = security_level == "strict"
    return AgentDefinition(
        description="Security code reviewer",
        prompt=f"You are a {'strict' if is_strict else 'balanced'} security reviewer...",
        tools=["Read", "Grep", "Glob"],
    )

options = ClaudeAgentOptions(
    allowed_tools=["Read", "Grep", "Glob", "Agent"],
    agents={"security-reviewer": create_security_agent("strict")},
)
```

The TypeScript equivalent calls a matching factory: `agents: { "security-reviewer": createSecurityAgent("strict") }`.